**Redirecting, queuing or scripting work for a Claude Code cloud session**

A lengthy Claude Code cloud session sometimes needs a course correction. At other times you already know the next step although Claude hasn't finished the current one, or you want a CI script to pass an instruction along. One CLI command covers all three needs, because it drops a message into the session's queue and returns without awaiting Claude's answer. On a machine signed in through `claude auth login`, that command is:

```bash
claude -p "Next, update the API documentation" --cloud <session-id>
```